To avoid keeping duplicates, Ruth, a lab researcher, filled her project folder with pointers to datasets stored elsewhere on her disk. She exports her Claude data for a new Linux machine, and the last screen lists items she didn't expect to see left out.

Those pointers are symbolic links, and an export from Claude Desktop on third-party (3P) doesn't move symbolic links in a project's folder. Ruth finds the files that each link points to and copies them onto the new device herself.

The rest of the project's files can move with the export if the project's folder is directly inside the **Projects** folder (by default `~/Claude/Projects`) and holds no more than 10,000 files and folders. Hidden files stay behind as well.